What happens to work that was in progress when a flagged Claude Managed Agents agent was paused? Each session halted by the pause carries on at the next message it receives once the pause is lifted, though the sandbox that the pause ended is not restored by lifting it. The step that makes continuing possible is clicking **Resume** and confirming with **Resume agent**.